# Worked example: tracing outbound data from a self-hosted Claude Managed Agents server

A platform engineer runs the Claude Managed Agents server on Kubernetes. Model calls go through a model gateway that sends them to Amazon Bedrock, and the cluster has an OpenTelemetry collector. She works out where two kinds of data go: telemetry and model calls.

**The log.** The server writes to standard error, and Kubernetes collects it from there. She wants the lines in the collector as well, so she adds this to the server's environment:

```bash
OTEL_LOGS_EXPORTER=otlp
```

The collector now receives log lines, which can identify people.

**Traces and metrics.** Her dashboards are empty at first, because the server records neither until the standard OpenTelemetry environment variables turn them on. She points those variables at her collector, and the server sends the data there only. A Prometheus endpoint is another way to expose metrics.

**Model calls.** For a gateway, the applicable terms come from the provider on the far side. Here that is Amazon Bedrock, so her organization's agreement with that cloud provider applies, including its data retention terms. The same rule would hold for Claude Models on Google Cloud (Google managed), using the agreement with that provider. Microsoft Foundry differs: Anthropic's data use terms apply to the calls under both Foundry hosting options, and Microsoft's terms apply to using Foundry as well.

**The model.** Her last check is the model that her agents use. Some models have their own data retention requirement, which follows them to every platform that offers them.